**Pointing the Claude Code GitHub Action at a Microsoft Foundry resource**

A Claude Code GitHub Actions workflow for Microsoft Foundry doesn't need a full endpoint URL, because Claude Code constructs it from your Foundry resource name. In Anthropic's example, `azure/login@v2` first signs in with `client-id`, `tenant-id` and `subscription-id` taken from the `AZURE_CLIENT_ID`, `AZURE_TENANT_ID` and `AZURE_SUBSCRIPTION_ID` secrets. Next, `anthropics/claude-code-action@v1` runs with `use_foundry: "true"` and `claude_args: '--model claude-sonnet-5'`. The resource name reaches that step through the environment variable `ANTHROPIC_FOUNDRY_RESOURCE`, where the placeholder is replaced with your own:

```yaml
env:
  ANTHROPIC_FOUNDRY_RESOURCE: your-resource-name
```